**Q: I'm new to tool calling with Claude and noticed that a tool definition can have `strict: true`. In which situations should I actually bother with it?**

That flag enables strict tool use, a Claude API feature that makes Claude's tool inputs follow the tool's JSON Schema. Four needs point toward it:

- You want tool parameters validated.
- You are building an agentic workflow.
- Your function calls have to be type-safe.
- A tool is complex and has nested properties.

Agentic workflows make the list because a dependable agent requires arguments that conform to the schema, and a wrong type or missing required field causes a runtime error. If any of the four describes your tool, add `"strict": true` to its definition next to `name`, `description` and `input_schema`.